**Q: Our deal team keeps asking me what's left before we can close. Is there something in Anthropic's legal plugins that tracks that?**

Yes. Anthropic's claude-for-legal GitHub repository includes a corporate-legal plugin, and its closing-checklist skill, invoked as `/corporate-legal:closing-checklist`, maintains an M&A deal's closing checklist with status, critical path and days to close. The skill calls itself self-updating: it takes in new items from diligence findings and schedule builds, tracks each item's status, and surfaces what is blocking the close. It is meant to run when you say things like "closing checklist", "what's left to close", "checklist status" or "add to the checklist", and it also runs on a scheduled status pull. As with everything in the plugin, its output is a draft for attorney review.